An events company opens a Slack channel for each conference and deletes it once the event wraps. The developer of its planning archive wants to keep what Claude worked on in those channels for next year's organizers.

Claude Tag session transcripts, which come from sessions in the cloud, have no default retention period, and the organization controls their lifetime. They are deleted along with their channel or Slack workspace. Three actions trigger that: removing a channel, deleting it in Slack, or disconnecting a Slack workspace. Afterward the Compliance API cannot return them.

If these transcripts must be retained, export them to your own archive as you ingest them through the Compliance API, whose content endpoints serve Claude Enterprise data only. For the events company, the export runs while the conference channel still exists, so post-event cleanup removes only the platform's copy.